**Who ships a ready-made driver for Claude's browser toolset? Names, please.**

Browser Use, Browserbase, and E2B each publish one, and Browserbase's is a Stagehand driver. A driver is the piece that operates the browser for the browser toolset, a beta class in Anthropic's Python and TypeScript SDKs. Set up the package as its provider's docs describe, then pass the driver instance itself as an entry in the tool runner's `tools`. The runner never closes it, so close it yourself when you're done. Before using anything but a throwaway browser, write a URL policy, since the SDK checks no URL without one, and use a profile that isn't signed in to accounts you wouldn't hand to Claude.